On a self-hosted Claude Managed Agents server whose web tools have not been enabled in the server's settings, web search and web fetch are both off. After you enable them, the searching and fetching do not originate from the server. Where the inference provider (the service answering model calls) offers the two tools, that provider is the one that runs them.